**Our MCP client got a link to a file from a tool, but `resources/list` doesn't show that file. Is the server broken?**

That alone is no sign of a bug. The Model Context Protocol (MCP) specification version 2026-07-28 says that resource links returned by tools are not guaranteed to appear in the results of a `resources/list` request, so your client should not assume they will. A tool MAY return such a link to provide additional context or data, and the link supplies a URI that the client can fetch or subscribe to:

```json
{
  "type": "resource_link",
  "uri": "file:///project/src/main.rs",
  "name": "main.rs",
  "description": "Primary application entry point",
  "mimeType": "text/x-rust"
}
```

Resource links support the same annotations as regular resources.